**Worked example: offboarding under Claude-issued auth**

An organization on Claude's Enterprise plan provisions Notion and Linear through Enterprise-managed auth (available on Team and Enterprise), using Claude-issued auth as the identity source. In this beta option Claude signs members into connected services, matching them by email. The organization also uses directory sync (SCIM). An engineer named Priya leaves, and IT marks her inactive in the directory.

The admin opens the Claude member list and finds Priya still there. That is expected: Claude removes a member when the directory deletes them, but not when the directory only suspends them or marks them inactive. It matters because membership is the one thing Claude checks before signing. Claude does not check SSO, MFA, or the connector's own sign-in rules. Claude-issued auth doesn't require an identity provider or SSO, although enforcing SSO for the Claude organization is still recommended.

IT deletes Priya from the directory, and the admin confirms that she no longer appears in the member list. Claude now stops signing her in to Notion and Linear, since it signs only for current members.

Two loose ends remain at the services. Access already granted there lasts until it expires. Her old accounts also still carry her email address, and if that address is later given to a new hire, the new person could be signed in to Priya's old account. The admin therefore removes her from Notion and from Linear before the address is reused.